**Q: I just changed my login form's validation. Can Claude Code actually try it in a browser on my dev server, or can it only read the code?**

It can try it. With Claude Code connected to Chrome through the Claude in Chrome extension (for example, by starting with `claude --chrome`), you can ask Claude to verify your changes on a local web app:

```text
I just updated the login form validation. Can you open localhost:3000,
try submitting the form with invalid data, and check if the error
messages appear correctly?
```

Claude navigates to your local server, interacts with the form, and reports what it observes. The actions run in a visible Chrome window in real time.